**Branch protection and human approval for Claude Code work**

Branch protection is a deterministic way to settle who has the last word on work done by Claude Code, and a person who approves the merge is another. Deterministic here means that the user configures the control and the outcome isn't left to the model. The non-deterministic counterpart is Claude's summary of what it did, where the account comes from Claude itself.